**Why a disposable machine suits worker experiments**

The keys in the quickstart stack's `.env` file are readable by you, which makes them readable by an agent whose commands run as you. For that reason, a throwaway machine is the preferred place to try out a worker for a self-hosted Claude Managed Agents server. More generally, worker machines shouldn't hold the server API key, and the container or VM should contain nothing worth protecting. The exposure comes from the unrestricted shell that the agent receives from `ant beta:worker poll`.